**`held: true` with `addPlugins`**

`held: true` in the result of `reloadPlugins()` means the `holdOnCacheImpact` option stopped a reload that would invalidate the conversation's prompt cache. In the TypeScript Agent SDK, any `addPlugins` folders in that call are not added. To add them regardless, repeat the call on the query `q` with the same list and leave the option out:

```typescript
const addPlugins = [{ type: "local" as const, path: "/opt/my-app/plugins/reports" }];
const first = await q.reloadPlugins({ addPlugins, holdOnCacheImpact: true });
if (first.held) await q.reloadPlugins({ addPlugins });
```

`addPlugins` needs Agent SDK v0.3.301 or later and Claude Code v2.1.301 or later.